Three separate chat messages, each asking one thing, interrupted a developer's afternoon while Claude tuned the response time of his bike-share support assistant on the Claude API. He would have preferred to settle the cost limit and the result to apply in one sitting.

The `AskUserQuestion` tool allows that: one call can carry several decisions, each posed as a question with concrete options. The claude-api skill's `latency-optimize` workflow has Claude write its findings in the reply first and then make the call. Each question gets two to four options, with the recommendation listed first and labelled "(Recommended)"; the restrictions questions in a first reply use "(Default)" instead.

There is no need to write an "Other" option by hand, because the tool appends a free-text option automatically. In headless runs, where the tool may be unavailable, the workflow asks one short question at a time.